Olu notices that tomorrow's constitutional law case seems to cut against the one from last week, and he wonders whether a practice tool takes that into account. Step 1 of the cold-call-prep skill, in the Law Student plugin of anthropics/claude-for-legal, gathers this kind of context before any questions are predicted. It identifies four things:

- the case name and citation
- the professor, taken from the class list in `~/.claude/plugins/config/claude-for-legal/law-student/CLAUDE.md`, because tone and focus vary by professor
- the class or subject area
- where the case falls in the syllabus

On the last point, the skill asks whether this is the first case on the topic, a narrowing case or a counterexample. Olu's observation about last week's reading bears directly on that question.